**Who supplies what: the two sides of a `cma-sandboxes` deployment**

Running Claude Managed Agents sessions on your own Kubernetes cluster splits the work between Anthropic's software and your infrastructure. Managed Agents is in beta on the Claude API and on Claude Platform on AWS, under the header `managed-agents-2026-04-01`. The goal is the sandbox-per-session pattern: every session starts in a fresh sandbox, which can have its own filesystem, resource limits, and network controls. The Helm chart is one of three ways to reach that goal. A spawn script and the SDK poller are the other two.

*Anthropic supplies* the `cma-sandboxes` chart and its images. The chart runs each session's pod under gVisor and places it behind the chart's network policies, with a filesystem and resource limits of its own.

*The cluster supplies* what that isolation rests on, and these pieces must exist before the install:

- nodes that run gVisor,
- a network plugin that enforces NetworkPolicy,
- the Agent Sandbox controller, which on Google Kubernetes Engine (GKE) is the Agent Sandbox add-on.

*Your namespace supplies* three more items, also ahead of time:

- labels for the Restricted Pod Security Standard,
- a Secret that contains the environment ID and the environment key,
- the TLS certificate for the dispatcher, the chart component that claims work and starts the pods.

*You also own transcript cleanup.* Sessions are stateful resources, and a transcript stays until you delete it. Managed Agents isn't eligible for Zero Data Retention (ZDR), with one exception: self-hosted Managed Agents under Legacy ZDR.

The chart's install guide on GitHub gives the setup steps for each kind of cluster.